# The held response and the turn behind it

In the Chat SDK × Claude Managed Agents quickstart (`managed-agents/chat-sdk` in `anthropics/claude-quickstarts`), a research turn and the HTTP response that displays it have separate lifetimes. The browser's `/api/chat` response stays open for the whole turn, minutes at a time. The turn itself runs inside a Managed Agents session, driven by the bridge, which is the server code that forwards agent messages to the chat.

**The user presses Stop.** This button replaces Send while a turn runs, and it aborts only the browser's request. The bridge does not watch that signal, so the research continues server-side. A message sent right afterwards queues behind it, and a slow next answer is therefore expected rather than a hang. The abandoned turn's replies are discarded by the bridge instead of being posted into the new request, but the session's event log keeps them. Picking the chat from the sidebar after the turn finishes replays everything, those replies included.

**The server restarts.** Restarting `npm run dev` normally costs nothing, because the sessions API holds the sidebar and transcripts. A turn in flight loses its held response and the browser reports a network error, while the session finishes the work and shows the replies when the chat is reopened.

**A proxy times out.** `src/main.ts` disables Node's own request timeout with `requestTimeout: 0`, and the socket inactivity timeout is already off by default. A reverse proxy or load balancer still reaps a quiet response at its own default, often 60 seconds, producing a network error in the browser. Deployments must raise the proxy's idle/read timeout for this route.

**A serverless platform caps duration.** Synchronous function limits are often seconds. Verify that the platform allows long streaming responses, or move the turn into a queue.